**Q:** I look after two organizations, one Claude Enterprise and one Claude Console. Can I reuse the same per-project cost script for both?

**A:** Not with the same breakdown. Reports by claude.ai project and project tag, a beta feature of the Usage and Cost Analytics API, are available only to Claude Enterprise organizations. A project tag is a label such as `cost_code` with the value `CC-4410` that the organization puts on a claude.ai project. For the Enterprise organization, group cost by project, by project tag, or by both. For the Claude Console organization, use the Usage and Cost Analytics API to break down cost by workspace instead.